Two heads of platform disagree over lunch. One wants to build AI features right away, and the other wants to make the live systems safe first. The second can point to Capitec, the South African bank in Anthropic's customer case study on Claude, which made its backbone safe for AI before it built anything with AI. "The biggest thing we didn't do is focus on asset creation," said Group CIO Andrew Baker. "We focused on asset protection." The groundwork existed already, because Capitec's rebuild on Amazon Web Services (AWS) had separated the systems that write data from the systems that read it. Capitec's own engineers built the bank's guardrails on that split, and only once the guardrails were in place did the bank let people choose their own tools.